**Design note: an admin tool for editing external keys on Google Cloud (Anthropic managed)**

*Scope.* The tool edits external key configs, an organization's CMEK (customer-managed encryption key) configurations, by calling the Update External Key endpoint on Google Cloud (Anthropic managed).

*Transport.* Requests go to `claude.googleapis.com`. The URL names the project, then `locations/global/claudeOrganization/invoke`, then the endpoint path. The bearer token is the output of `gcloud auth application-default print-access-token`.

```bash
curl https://claude.googleapis.com/v1/projects/$ANTHROPIC_GOOGLE_CLOUD_PROJECT/locations/global/claudeOrganization/invoke/v1/organizations/external_keys/$EXTERNAL_KEY_ID \
    -H 'Content-Type: application/json' \
    -H 'anthropic-version: 2026-10-21' \
    -H "Authorization: Bearer $(gcloud auth application-default print-access-token)" \
    -d '{}'
```

*Read-only fields.* For a Google Cloud key, the tool shows the provider and `key_name` as permanently read-only. Neither can be changed at all, so the tool has no need to check for a referencing workspace before disabling those two inputs.

*Provider display.* The `provider_config` block describes the KMS (key management service) provider. In the endpoint's sample response, which is for an AWS key, the block has `"type": "aws"`, the KMS key ARN in `kms_arn`, a `region` such as `us-east-1`, and a `role_arn` such as `arn:aws:iam::111122223333:role/anthropic-cmek`. The tool uses that layout only for AWS keys.

*Error handling.* On failure the tool looks at `error.details.error_code` in the response body. It recognizes `sandbox_egress_restricted`, which arrives with HTTP 403, and `external_key_in_workspace_policy`, which arrives with HTTP 400. A fallback branch covers the general HTTP errors, which any method can also return.